Only four results fall below 99% of English across the published columns for two Claude models on the zero-shot Global-MMLU multilingual benchmark. Three of them, 98.8% in Bengali, 98.4% in Swahili and 97.2% in Yoruba, belong to Claude Opus 5.6, whose remaining languages are at 99.0% or higher. The fourth, 98.5% in Yoruba, belongs to Claude Fable 5.2, which otherwise stays at 99.2% or above. Neither model can be called better on this basis, as each is measured against its own English score.